**Q: I already send PDFs to Claude through regular Messages calls. I assume batches need some special attachment format, so how much do I have to rewrite?**

The content blocks carry over unchanged. Within a Message Batches API entry, the `params` object holds a `messages` list, and the PDF goes in the same `document` block that a regular Messages API call uses. A `text` block with your question follows it. In Python, with `pdf_data` holding the base64-encoded PDF, the user message's content looks like this:

```python
content = [
    {
        "type": "document",
        "source": {
            "type": "base64",
            "media_type": "application/pdf",
            "data": pdf_data,
        },
    },
    {"type": "text", "text": "Extract 5 key insights from this document."},
]
```

What changes is the wrapper: `model`, `max_tokens` and `messages` move into `params`, next to a `custom_id`, in the `requests` list given to `client.messages.batches.create`.